**Since Claude apps gateway is a private endpoint, I figured one isolated subnet with no internet access would do on AWS. Right?**

That won't meet the AWS example's requirements on either count. The example deployment of Claude apps gateway needs a VPC with at least two private subnets, and they must be in different Availability Zones (AZs), because the internal load balancer requires subnets in two AZs. The subnets also need outbound internet access through a NAT gateway. Being a private HTTPS endpoint describes how developers reach the gateway, but the gateway still has to make outgoing connections to Amazon Bedrock and to your identity provider, and the NAT gateway provides that egress.